**An email arrived with a KMS ARN, supposedly from our customer's IT team. If it's not really theirs, registration for EFS will just fail, right?**

Don't count on that. Anthropic doesn't check who owns a key that you add for an Enterprise Frontier Safeguards (EFS) customer on Claude Platform, and whoever owns the key controls the encryption of that customer's data.

The check falls to you, and it comes before adding the key. Look at the AWS account in the ARN, or the Google Cloud project or Azure tenant for keys on those clouds, and confirm that it belongs to the customer. Verify it against your own records or with a contact you already trust. Attaching a key to a workspace is permanent, so do this first.